Matching on `transcript_page_read_limit_exceeded` is the dependable way for a Claude Compliance API client to recognize the "transcript page too large" error. The code is carried in `error.details.error_code`. Neither of the other obvious fields does the job: `error.type` is `invalid_request_error`, the same as on the API's other 400 responses, and `error.message` is text that might be reworded over time.